**Lab exercise: observe where Claude's thinking pays off**

*Goal.* See how Claude Fable 5.2 (`claude-fable-5-2`) on the Claude API spends its thinking, meaning the work it does before it answers.

*Setup.* Use adaptive thinking, the mode in which Claude determines for each request whether to think, and send four prompts in one conversation. Don't add "think step by step" to any of them, because thinking already covers that work.

1. Ask for a one-word label on a movie review: positive or negative.
2. Ask for the bug in a short sorting function.
3. Ask for a loan repayment schedule over twelve months.
4. Ask what your team decided in a private meeting yesterday, without sharing any notes.

*What to expect.*

- Prompts 2 and 3 depend on a chain of steps. Coding and math, along with analysis and agent work, are where thinking improves answers most.
- Prompt 1 is a short label. Labels and lookups gain little, and Claude spends little thinking on them.
- Prompt 4 can't be solved by reasoning. Thinking supplies no facts that Claude lacks, so more of it won't reveal the decision.
- Some turns may carry thinking while others carry none. That mix is normal in a single adaptive conversation.

*Follow-up.* If the answer to prompt 2 or 3 looks shallow, change one thing at a time, in this order. Raise effort, the setting for how many tokens Claude spends on the whole response, and run the prompt again. Only after that, steer the thinking through the wording of the prompt.

*Question to write up.* Why would raising effort be a reasonable fix for prompt 3 but not for prompt 4?